A company that sells contract-review software built on Claude has marked a law firm as eligible for extra safeguards. Days later the firm's storage capability is still switched off, and its approval still shows as waiting.

The company offers Enterprise Frontier Safeguards (EFS) to its customers on Claude Platform. A customer's EFS approval covers features such as `storage`, and such a feature can stay `inactive`. The first thing to check is when the mark was made. If the company marked the law firm while it had only the zero data retention (ZDR) terms, that mark leaves `storage` set to `inactive`, and the firm's EFS status can stay `pending`.

Any other cause goes to the company's Anthropic account team. A company that has no account team contacts the Anthropic sales team at https://claude.com/contact-sales.